**`AgentCoreCloudWatchPolicy` in the long-horizon coding agent demo**

`AgentCoreCloudWatchPolicy`, an IAM policy generated by the CDK stack of `anthropics/riv2025-long-horizon-coding-agent-demo`, allowed only `cloudwatch:PutMetricData` and included no `logs:*` permissions. The demo's OTEL exporter is configured to write to CloudWatch Logs, but under this policy it silently failed to create the log group or write events. LEARNINGS.md reports the consequence: any container error was completely invisible, which made every subsequent debugging step much harder.